A developer who wants a Claude Agent SDK agent (Python) reachable over HTTPS, without managing servers and with scale-to-zero when traffic stops, does not need a new container definition. In the Claude Cookbook recipe "Hosting your agent", the Dockerfile from the local Docker tier is reused unchanged in tier 2, which hosts it on Modal through `modal.Sandbox`. The resulting address is open to the public, so an unprotected deployment lets anybody holding the link run up charges against the owner's Anthropic API budget.